The MYOB plugin for Claude, which gives a read-only view of MYOB Business numbers and is currently in beta, lists seven tools on its Claude marketplace page:

- `myob_get_business_info`
- `myob_get_financial_year_dates`
- `myob_get_outstanding_customer_balances`
- `myob_get_outstanding_payables`
- `myob_get_profit_loss`
- `myob_get_sales_invoice_totals`
- `myob_get_standard_payment_terms`

Every tool name begins with the prefix `myob_get_`.